A developer's Model Context Protocol (MCP) server asks readers which newsletters they want. Because answers could only be single values, she has been collecting one comma-separated string and splitting it by hand.

SEP-1330, created 2025-08-11, extended `ElicitResult`, the result of an elicitation (a request for user input). It previously allowed only primitive types; the proposal added string arrays for multi-select enums:

```typescript
export interface ElicitResult extends Result {
  action: "accept" | "decline" | "cancel";
  content?: { [key: string]: string | number | boolean | string[] };
}
```

In this TypeScript definition `string[]` is the new member. With a multi-select field, the chosen newsletters come back to the server as an array under that field's key. Since `content` is optional and `action` has three possible values, her code handles all three and does not assume `content` exists. The current MCP specification overrides this Final, historical proposal.